**Our team moves between laptops and phones all day. I assumed the merged chat and Cowork experience in Claude Enterprise only runs in the desktop app. Is that right?**

That assumption is mistaken. Unified Claude, Anthropic's single experience for chat and Cowork, is generally available to Claude Enterprise organizations on three surfaces: web, desktop, and mobile. Someone on your team can use it in a browser, in the desktop app, or on a phone, provided your organization has it turned on. Anthropic's changelog names all three platforms in its general availability announcement, which followed a public beta. The feature is an organization setting found under Organization settings > Capabilities, and new Enterprise organizations have it on by default.